**If I'm self-hosting Claude Managed Agents, why does it want a key from the Claude Console at all? I assumed the key I generate locally covers everything.**

The two keys do different jobs. Your server still makes model calls, and for those it uses a Claude API key that you create in the Claude Console. That key replaces the `sk-ant-...` placeholder in the Compose stack's `.env` file. The locally generated one is the server API key, which your applications send to your own server:

```bash
ANTHROPIC_API_KEY=sk-ant-...
CMA_SERVER__API_KEY=$(openssl rand -hex 32)
```

One naming overlap can confuse people. When you point the `ant` CLI at your server, you set the shell's `ANTHROPIC_API_KEY` to the value of `CMA_SERVER__API_KEY`, not to the Claude API key.